**Q: I spend half my week flipping between Brevo reports and a chat window. If I hook Brevo up to Claude, can I just ask about my campaigns right there?**

Yes, that is what the Brevo listing in the Claude marketplace describes. Once Brevo is connected to Claude, you can analyze email campaign performance and A/B test results, look up contacts, and explore audience segments. According to the listing, you do this in plain language and without leaving your conversation. A question such as how a recent email campaign performed, or how the versions in an A/B test compared, can be asked in the chat itself. The same goes for finding a particular contact or looking through the segments of your audience.